Samir is building a browser-based assistant for a design studio and wants crisp vector logos for each connected server. His first attempt inserts the downloaded markup straight into the page. A colleague opens one of the files and finds a script inside it.

Under the Model Context Protocol (MCP) specification, version 2026-07-28, servers expose such logos through the `icons` property, and an icon payload MAY contain executable content, such as SVG with embedded JavaScript or extended capabilities. Consumers must exercise caution both when fetching and when rendering icons.

Samir has two permitted options: consumers MAY disallow specific file types, or otherwise sanitize icon files before rendering. Clients that render icons SHOULD support `image/svg+xml`, with security precautions, and MUST support `image/png` and `image/jpeg`. Since the studio wants vector graphics, he can keep SVG and sanitize each file first.